A single-threaded Managed Agents agent is recognizable in a Claude API response by one null value:

```json
{"multiagent": null}
```

An agent set up for orchestration has an object there, either a coordinator (`type: "coordinator"`) or a `type: "multiagent_20261001"` configuration. A client reading the result of the beta Create Agent endpoint (`POST /v1/agents`, with `managed-agents-2026-04-01` in `anthropic-beta`) therefore handles three cases for the `multiagent` field: null and the two object types.